Finding out in Python whether an end customer (a vendor's own customer) has Anthropic's approval for zero data retention (ZDR) takes three steps on the Claude API: build a client, fetch that customer's user profile, and inspect its programs. The Anthropic Python SDK covers these with `anthropic.Anthropic()`, `client.user_profiles.retrieve(profile_id)` and `profile.programs`, where `profile_id` identifies the profile.

```python
client = anthropic.Anthropic()
profile = client.user_profiles.retrieve(profile_id)
print(profile.programs)
```